`SlackChannels.New` and `SlackChannels.List`, under `client.Beta.Organization.ClaudeTag` in the Anthropic Go SDK, are beta methods that work on the collection path /v1/organizations/claude_tag/slack_channels. `New` sends POST and returns a single `*anthropic.BetaClaudeTagSlackChannel`. `List` sends GET and returns a cursor-paginated `*pagination.PageCursor[anthropic.BetaClaudeTagSlackChannel]`. Each takes a context and its own params struct, with no channel ID argument.

```go
client.Beta.Organization.ClaudeTag.SlackChannels.New(ctx context.Context, params anthropic.BetaOrganizationClaudeTagSlackChannelNewParams) (*anthropic.BetaClaudeTagSlackChannel, error)

client.Beta.Organization.ClaudeTag.SlackChannels.List(ctx context.Context, params anthropic.BetaOrganizationClaudeTagSlackChannelListParams) (*pagination.PageCursor[anthropic.BetaClaudeTagSlackChannel], error)
```